**A teammate's pull request uploads a file and registers a skill, then creates a Managed Agents session. Only the session call has an `anthropic-beta` header. Did they forget it on the other two?**

They got it right. The Files API at `/v1/files` and the Skills API at `/v1/skills` have left beta, so neither needs `anthropic-beta`. The session call is a Claude Managed Agents endpoint, and those do require it:

```
anthropic-beta: managed-agents-2026-04-01
```

All three requests still need an `anthropic-version` header (for example `2026-10-21`) and an API key, sent in `x-api-key` or as `Authorization: Bearer <key>`. If the code later touches memory stores, those endpoints take a different beta value, `agent-memory-2026-07-22`, and sending both values on a memory store request returns a 400.